The MLflow Skills plugin, which lets users improve AI agents from Claude Code with MLflow, has a fix workflow with a set order of steps. Regression tests are written first, and changes to the agent are made afterward. The plugin's Claude marketplace listing calls this "a disciplined fix workflow" and counts it among the key capabilities. MLflow 3.8+ is required.